**One model declines, another picks up the turn**

If a Claude model refuses partway through a turn, a different model can take that turn over. On the Claude API this handover is called fallback, and it works with Resumable Messages, the beta feature for resuming a turn (header `resumption-2026-10-08`). A developer who has no usable resumption token and instead continues the refused turn with a new `user` message must treat pending tool calls with care. The calls should not be run, and the `tool_use` blocks get error `tool_result` blocks at the start of that message, apart from skipped calls.